`agent.entrypoint` is the logger name used in `bedrock_entrypoint.py` in the archived Long-Horizon Coding Agent Demo. It appears in CloudWatch events and is used to filter relevant entries.

```python
logging.basicConfig(level=logging.INFO, format='%(asctime)s [%(name)s] %(levelname)s %(message)s')
logger = logging.getLogger("agent.entrypoint")
# Use: logger.info("...") NOT print("...")
```

The ONBOARDING.md guide marks the reason as critical: CloudWatch does not capture `print()` when the code runs in AWS Bedrock AgentCore. Only output from Python's `logging` module reaches CloudWatch, via OTEL (OpenTelemetry) auto-instrumentation.